**A pinned rule stopped matching after a Slack channel changed**

Your gateway mapping, AWS trust policy condition, Google Cloud IAM binding, or VPC Service Controls rule worked for Claude Tag's federated agent access and then quit matching. Look at what happened to the Slack channel. Recreating a deleted channel produces a new agent, and starting or ending sharing with another Enterprise Grid workspace may alter the identifier too. A rule tied to a full subject ending in `/agent/cagt_...` needs an update each time that value, the channel's agent ID, changes.